The maintainer of a mobile app repository notices that several contributors have the same plugin enabled on their claude.ai accounts, and its skills clash with the project's conventions. She has been messaging people one by one, asking them to switch it off before working there.

A committed project setting replaces those messages. Claude Code loads account plugins from claude.ai as `<name>@synced`, and the `enabledPlugins` setting decides which ids are on. To exclude one from the project's terminal sessions, she sets its key to `false` in the repository's `.claude/settings.json` and commits the file:

```json
{
  "enabledPlugins": {
    "<name>@synced": false
  }
}
```

That file reaches everyone who clones the repository. A higher-precedence source, such as a contributor's `.claude/settings.local.json`, can still override it, and plugins that an organization requires on claude.ai can't be turned off individually.